**Q: My understanding is that the `managed_agents` folder in claude-cookbooks has notebooks, and that complete applications are kept in a different repo. Have I got that right?**

You have. The `managed_agents` directory of the GitHub repository anthropics/claude-cookbooks holds notebooks, which are tutorials for Claude Managed Agents, Anthropic's hosted runtime for stateful, tool-using agents. Full runnable apps built on Managed Agents are in a separate repository, anthropics/claude-quickstarts, in its `managed-agents` directory: https://github.com/anthropics/claude-quickstarts/tree/main/managed-agents. Note the spelling when you navigate: the cookbook folder is written with an underscore, and the quickstarts folder is written with a hyphen.